An app that ingests Zoom cloud recordings automatically needs a signal that tells it when to fetch the files. The approach in the Zoom plugin for Claude is to start from webhooks, the event notifications that Zoom sends to a subscribed app. The app subscribes to the recording-related ones, and when one fires, it calls Zoom's recordings endpoints to fetch the recording files. The plugin's recording pipeline example, found under `partner-built/zoom-plugin` in the anthropics/knowledge-work-plugins repository, gives `recording.completed` as one such webhook.